**How model, effort and remotes affect `/code-review` with no target**

`/code-review` in Claude Code can skip some commits when you give it no target. Unless it detects a Graphite or git-town stack, a run on Claude Opus 5 at `medium` or `high` effort compares against your branch's upstream, leaving out commits you already pushed there. On any other model or effort level, a fork with a remote named `upstream` lets Claude Code v2.1.359 or later compare against that remote and skip commits already there. Passing a target such as `main...my-feature` reviews the whole branch.